**The store deployment of Claude for Outlook keeps failing for our tenant. Is there another way to push it out?**

Yes. An IT administrator can skip the store and upload the add-in's manifest file directly. The manifest is the XML file that the administrator hands to Microsoft 365 to install Claude for Outlook, and Anthropic publishes it here:

```
https://pivot.claude.ai/manifest-outlook.xml
```

Download it and save it to a secure location. You then upload that file under Settings, then Integrated apps, in the Microsoft 365 Admin Center, assign it to people, and finish the deployment. Microsoft Graph admin consent still has to be granted afterwards. The manifest route is also the recommended fallback when the add-in has not appeared for people 72 hours after a store deployment.